**Q: My cease-and-desist draft from the ip-legal plugin still has citation placeholders. I figured the skill was supposed to go find the case law and fill those in. Did something break?**

Nothing broke. The `/ip-legal:cease-desist` skill in Anthropic's claude-for-legal repository does not research citations. Placeholders stay as placeholders unless one of two things happens: you provide the authorities, or a connected research tool returns them. The skill's stated reason is that "Inventing cites is professional responsibility exposure." So an unfilled placeholder is the intended result when no authority has come from you or from a research tool. To fill it, supply the authority yourself or have a connected research tool return it.